**What remains to do after a legal reply goes out**

Sending a reply to a legal inquiry leaves work behind: steps to take once it has been sent, reminders to put on the calendar, and requirements to track or log the matter. Those three items are numbered one to three at the end of each generated response, under the heading "Follow-Up Actions". The list is part of the output format defined by `/legal-response`, the template-based response skill in Anthropic's Legal Productivity Plugin (GitHub repository anthropics/knowledge-work-plugins).